**Q: We're a tiny startup with no style guide yet. I figure `/brand-review` is useless to us until we write one?**

It still works without guidelines. In that case the `brand-review` skill in Anthropic's Marketing plugin runs a generic review in three parts. Clarity asks whether the main message is clear within the first paragraph, sentences are concise, the structure is logical, and nothing is ambiguous or unclearly referenced. Consistency asks whether tone and formatting hold steady and whether the copy avoids switching between synonyms for the same concept. Professionalism asks whether the piece is free of typos, grammatical errors and awkward phrasing, whether its tone suits the intended audience, and whether its claims are supported or substantiated.